`ls "<new-directory>/.env"` is the guard in front of the command that stops the old stack when you upgrade self-hosted Claude Managed Agents on Docker Compose. It checks that the new release's `.env` file exists before `docker compose down` runs. Run the pair from the old Compose directory, replacing `<new-directory>` with the full path of the new archive's `compose` directory:

```bash
ls "<new-directory>/.env" && docker compose down
```

Leave `-v` off `docker compose down`, since that option deletes the database.